**Checking a leftover config before upgrading session hosts**

Sofia operates the machines on which her company runs Claude Code sessions itself. A colleague once left a cloud provider and a sign-in command in the config on those machines during a trial. She is preparing an upgrade and wants no surprise charges on the company's cloud account.

Those machines run Claude Code's self-hosted runner, and version 2.1.340 (December 8, 2026) included a breaking change for it: sessions were changed to use the cloud provider and sign-in command in `managed-settings.json`, on the organization's own cloud bill.

The order of steps matters. Before updating, Sofia opens `managed-settings.json` and deletes any cloud provider or sign-in command there that she doesn't want. Whatever remains is used by sessions after the update, and her organization's cloud bill carries that usage.